**Pulling Claude API spend and consumption into your own code**

Suppose a finance lead wants a budget report, an engineering manager wants each project's share of Claude API expenses split by workspace, and a developer wants to know how well caching is working. All three need the organization's usage and cost figures in a form that a script can read. Executive summaries, chargebacks and ongoing consumption tracking for cost optimization draw on the same data. Anthropic exposes it through the Usage & Cost Admin API, which is called with an Admin API key.